# Code review: a token counter that undercounts with Claude prompt caching

This Python SDK code calls Claude Opus 5.6 through the Messages API with automatic prompt caching, enabled by the top-level `cache_control` field, and logs the prompt size.

```python
client = anthropic.Anthropic()

response = client.messages.create(
    model="claude-opus-5-6",
    max_tokens=1024,
    cache_control={"type": "ephemeral"},
    messages=messages,  # the conversation history
)
print("prompt size:", response.usage.input_tokens)
```

**Comment 1: the label is wrong.** With caching, `input_tokens` covers only the tokens after the last cache breakpoint, the point where the cached prefix ends. Those tokens were neither read from the cache nor written to it. When caching works well, this number is typically far below the real input, so it misleads anyone reasoning about costs or rate limits from this log.

**Comment 2: add all three fields.** The `usage` object reports the input in three parts, and their sum is the total:

```python
usage = response.usage
total_input_tokens = (
    usage.cache_read_input_tokens
    + usage.cache_creation_input_tokens
    + usage.input_tokens
)
print("prompt size:", total_input_tokens)
```

Consider a request that reads 100,000 tokens from the cache, writes 0, and carries a 50-token user message after the breakpoint. The original line prints 50, while the corrected one prints 100,050.

**Comment 3: streaming needs a different location.** If this call moves to streaming, take the same three fields from the `message_start` event.

**Comment 4: budget for thinking.** If the history includes thinking blocks, which hold Claude's reasoning from earlier turns, any that are read from the cache count as input tokens in the usage metrics. Include them in the cost calculation and in the token budget.